`CLAUDE_CODE_BS_AS_CTRL_BACKSPACE`, set to `1`, is the Claude Code environment variable setting for a Ctrl+Backspace problem on macOS and Linux. Claude Code on those systems reads `^H` as plain Backspace, so a terminal that sends `^H` for Ctrl+Backspace erases only one character when that combination is pressed. The value `1` corrects this case. The value `0` serves a different symptom, where plain Backspace deletes a whole word on Windows.